**Recently updated matters and missing email addresses**

Asking an outside firm for news just after it has reported serves no purpose, so a matter with a status update inside the past 10 days is passed over. A missing address is a different problem. If the log's `outside_counsel.email` field is null, a Gmail draft cannot be addressed and is skipped, yet the markdown draft of the request is written anyway. Claude is given both instructions by the oc-status skill, found in the litigation-legal plugin of Anthropic's claude-for-legal GitHub repository.